**Q: Windows user on a Team plan. Do I get the Bash fixes from Claude Code 2.1.335? Can the command splitting be switched off?**

You get them as of the next release. On Windows, Claude Code 2.1.336 changed three Bash fixes from version 2.1.335 to also apply on Team, Enterprise and API keys: the long-command fix, the path-hint fix and the working-folder fix.

To turn off the command split, use `disableWindowsBashCommandSplit`. The Claude Code changelog describes it as turning off the command split, and both the extended fixes and this switch are listed under Windows.